Knowing which Okta app is calling is not quite enough for a fitness studio's workout-plan generator. The developer also wants Claude API access to depend on an extra label in the token, such as one marking the production environment, and has considered writing a proxy to inspect tokens first.

Workload Identity Federation on Claude Platform supports this through custom claims. A federation rule normally matches the token's `sub` claim, which Okta sets to the service app's Client ID. Finer-grained scoping takes two steps.

In Okta, the developer adds a claim to the access token in the custom authorization server's **Claims** tab. In the Anthropic federation rule, the developer matches that claim with either the `claims` map or a `condition` written in Common Expression Language (CEL). The rule's `match` block should stay at the narrowest scope that fits the use case.